**Two ways forward when claude.ai refuses another MCP tunnel**

An organization on Claude Enterprise that can't create another MCP tunnel has two options. The first is to pick an unused tunnel and remove it alongside the person who runs its tunnel stack, accepting that the removal is a permanent archive. The second is to raise the limit with the Anthropic account team as a question. Both options apply to the limit of 10 tunnels and equally to the wording **This organization already has the maximum number of tunnels it may create**.